An agency producer is choosing among several video models for a talking-spokesperson ad and wants to know which one to start with and why.

The QuickDesign skill's UGC video pipeline defaults to `seedance-2.0-r2v` (Seedance 2.0 reference-to-video). The skill says that it is the only currently active model supporting all four primitives that the method depends on:

1. Reference labels (`@Image1`, `@Image2`), which anchor identity and setting without long verbatim descriptions.
2. Audio reference (`audio_urls`), which locks voice character across segments without TTS (text-to-speech) chains.
3. An integer duration grid of 4–15s, which matches natural speaking-segment lengths.
4. A reasonable price for iteration, about 440–520 credits per 11–13s segment with audio.

The skill also says that its model picker should be updated when a new model supporting the same primitives lands. Until then, the pipeline assumes Seedance 2.0 R2V.